**Stopping plugin suggestions in Claude Code cloud sessions**

Plugin suggestion cards in a Claude Code cloud session are turned off through permission rules, and where the rules go depends on the setup. If the managed settings that apply to the session set `allowManagedPermissionRulesOnly`, repository permission rules are ignored, so the managed settings must hold them. Otherwise, a session that reads the repository's `.claude/settings.json` takes them from a commit to that file:

```json
{
  "permissions": {
    "deny": ["SearchPlugins", "SuggestPluginInstall"]
  }
}
```

In either location, the rules deny the same pair of tools, `SearchPlugins` and `SuggestPluginInstall`.